## Claude Code's credential store

The credential store on the developer's computer is where Claude Code keeps the organization sign-in that delivers Enterprise Admin Console settings, along with the sign-in to the organization's gateway or Amazon Bedrock proxy. On macOS, the store is the Keychain. On Linux, it's the file `.credentials.json` in Claude Code's configuration directory, and macOS uses that file too if the Keychain refuses the write. On Windows, it's that file or Windows Credential Manager.